On-demand compaction summarizes a Claude API conversation only when the application asks for it. The feature is in beta and requires the `compact-2026-09-04` beta header. One request carrying the `compaction` parameter is the whole trigger: Claude returns a summary instead of a reply, and the application then continues the conversation from that summary rather than from the original messages. The choice of when to send that request belongs to the application's own code.